Ines maintained developer tooling at a company that published packages to its own npm registry. She wanted every engineer on one exact release of the team's Claude Code plugin. Colleagues in an office with a slow link also complained that plugin marketplace git operations gave up after half a minute.

Both needs were met by Claude Code 2.1.51 (February 24, 2026). When installing plugins from npm sources, it added support for custom npm registries and for pinning a specific version, so Ines could use the company registry and hold everyone to one release.

The same release raised the plugin marketplace's default git timeout from 30s to 120s. It also introduced the `CLAUDE_CODE_PLUGIN_GIT_TIMEOUT_MS` environment variable to configure that timeout, which Ines could set for any office where 120s was still too short.